**Q: Claude subscription, older Claude Code build. Which version do I need for the effort hotkeys?**

It depends on which keys you want. When you connect with a Claude subscription or an Anthropic API key, the shortcuts that step the effort level up or down in the prompt input require Claude Code v2.1.311 or later, and the session must be one that fetches feature flags.

The alternative pair, `Ctrl+X =` to raise and `Ctrl+X -` to lower, has a higher minimum: v2.1.323 or later. So on a version from v2.1.311 up to but not including v2.1.323, `Shift+Up` and `Shift+Down` are the keys available to you. If your build or session doesn't qualify, run `/effort` and pick a level there.